**Copied files are on the device, but conversations don't show**

A user opens Claude Desktop on third-party (3P) on a new device and finds that chats, tasks, Code sessions, or projects are absent, even though an administrator copied the data folders over from the old device. Having the folders at the right paths isn't the only condition: the files also have to belong to that user. The administrator should therefore confirm who owns the copied files and make sure the owner is the user whose data was moved.